A workload that needs a 1M token context window by default, 128k max output tokens, and images as large as 2,576 pixels on the long edge can run on Claude Opus 4.8 (`claude-opus-4-8`). The 1M default applies on four platforms: the Claude API, Amazon Bedrock, Google Cloud, and Microsoft Foundry. Developers moving from Claude Opus 4.7 keep the same tools and platform features on this model, released May 28, 2026, with support from computer use, task budgets, and the advisor tool.